Priya maintains a booking service and moves between tools all day. She debugs in a terminal each morning, reads changes in a graphical window after lunch, and edits in PyCharm in between. She has been keeping three copies of her project instructions, assuming each Claude Code tool needs its own.

One copy is enough. Claude Code uses the same underlying engine on all of its surfaces: the CLI, Desktop, VS Code, JetBrains, web, and mobile. Each is tuned for a different working style, and she can mix them within one project. Local sessions in the CLI, Desktop, and the IDE extensions all read the same settings, `CLAUDE.md`, and `.mcp.json` files. Priya can keep a single set of those files, and her local terminal, Desktop, and PyCharm sessions will all pick them up.